An e-learning company produces very long course workbooks in overnight jobs, and each department picks its own Claude model. The engineer wants an allowlist that says which choices may go beyond the usual response length.

The feature in question is the `output-300k-2026-03-24` beta header, which permits up to 300k output tokens on the Message Batches API. It is a beta, and it concerns batch requests, not the synchronous Messages API limit. Nine models support it:

- **Sonnet:** Claude Sonnet 5.5, Claude Sonnet 5, Claude Sonnet 4.6
- **Haiku:** Claude Haiku 5.5
- **Opus:** Claude Opus 5.5, Claude Opus 5, Claude Opus 4.8, Claude Opus 4.7, Claude Opus 4.6

His job runner can attach the header whenever a department's model matches one of these nine and the workbook is submitted through the Message Batches API.